**What exactly can one session change about its agent in Claude Managed Agents without touching the saved agent? I'd like the full list of fields.**

Five fields: `model`, `system`, `tools`, `mcp_servers` and `skills`. You supply them through the `agent_with_overrides` form of `agent` when creating a session in Managed Agents (beta). Its shape is:

```
{type: "agent_with_overrides", id, version?, model?, system?, tools?, mcp_servers?, skills?}
```

`id` identifies the agent, `version` is optional, and each of the five override fields is optional too. Whatever you include replaces the agent's configuration for that session only. One warning applies to `model`: the agent's `effort` isn't carried into the override, so leaving `effort` out runs the session at that model's default effort level.